**Q: New admin here. A colleague had told Claude not to ask for her second verification step on her home browser. Does that survive a forced sign-out?**

No. The Claude Enterprise Admin API sign-out (`POST /v1/organizations/users/{user_id}/sign_out`, in beta) clears the record of browsers where she chose to skip Claude's two-step verification, so her next sign-in on that browser asks for the second step.

The same request removes the push-notification registrations Claude holds for her phones, desktop apps and browsers, which stops notifications to them. That removal is asynchronous. It usually finishes within a minute and in rare cases takes longer.

Don't read a 200 response as proof of either step. It confirms neither the cleared browser record nor the push removal.